The stream-first pattern fixes the order of two TypeScript SDK calls on a Claude Managed Agents (beta) session: `client.beta.sessions.events.stream()` runs before `client.beta.sessions.events.send()`. The order matters because the event stream delivers only what occurs after it opens. Whatever happened earlier does not arrive on it, so a client that sends first can miss events.

```typescript
const stream = await client.beta.sessions.events.stream(session.id);
await client.beta.sessions.events.send(session.id, {
  events: [
    { type: "user.message", content: [{ type: "text", text: "Review the auth module" }] },
  ],
});
```